Five environment variables supply everything account-specific when curl lists Managed Agents sessions on Claude Platform on AWS: `AWS_REGION`, `AWS_ACCESS_KEY_ID`, `AWS_SECRET_ACCESS_KEY`, `AWS_SESSION_TOKEN` and `ANTHROPIC_AWS_WORKSPACE_ID`. The region is used twice, once in the host and once in the SigV4 signing string.

```bash
curl https://aws-external-anthropic.$AWS_REGION.api.aws/v1/sessions \
    -H 'anthropic-version: 2026-10-21' \
    -H 'anthropic-beta: managed-agents-2026-04-01' \
    --aws-sigv4 "aws:amz:$AWS_REGION:aws-external-anthropic" \
    --user "$AWS_ACCESS_KEY_ID:$AWS_SECRET_ACCESS_KEY" \
    -H "x-amz-security-token: $AWS_SESSION_TOKEN" \
    -H "anthropic-workspace-id: $ANTHROPIC_AWS_WORKSPACE_ID"
```

This request calls List Sessions, a beta endpoint of the Claude API.